Nothing arrives. Chloe, a volunteer building a Zoom chat bot for a community theatre's rehearsal schedule, types to her bot and her laptop's logs stay empty. For a bot that receives no webhooks, the Team Chat troubleshooting guide in the Zoom plugin, part of Anthropic's knowledge-work-plugins repository, gives five checks. ngrok must be running, started with `ngrok http 4000`. The Bot Endpoint URL in Zoom Marketplace must match the ngrok URL. The server must be running, started with `node server.js`. The slash command must be configured in Zoom Marketplace. The bot must be installed in her account. Chloe then tests by typing her bot's slash command in Zoom Team Chat, following the guide's example:

```bash
# In Zoom Team Chat, type:
/yourbot test

# Should see webhook in server logs
```